Setting up a customer-managed encryption key (CMEK) on Claude Platform on AWS involves work in AWS and in the Claude Console, so the person doing it needs access on both sides. Creating the AWS KMS key and setting its policy happen in the account hosting the organization and call for `kms:CreateKey` and `kms:PutKeyPolicy`. On the Claude Console side the required role is **Admin**. Getting into the Console at all takes an IAM principal that has `aws-external-anthropic:AssumeConsole`.